**Q: Our trial is for a medical device. What extra citations does Anthropic's clinical-trial-protocol skill add that a drug study wouldn't get?**

Device protocols get a device-specific category of 5-10 references in the References section, under Step 4 of the skill in the anthropics/healthcare repository. Four kinds of FDA document are shown. One is the 510(k) Summary for the predicate device, cited by its K number. Another is the De Novo Classification Order, cited by its DEN number. The third is the FDA device classification with its product code, and the fourth is the Class II Special Controls Guidance for the device type. Each template ends with an "Available at" link to an FDA site. The category is included only if the intervention is a device.